**Composite limits in the Salesforce REST API**

Composite, called with `POST /composite`, bundles several subrequests with cross-references into one Salesforce REST API call. It accepts at most 25 subrequests, and at most 5 of those may be query or sObject-collections subrequests. Composite Collections, which use `/composite/sobjects` to work on multiple records in one call, handle at most 200 records. These limits are stated in the salesforce-api skill reference in the claude-tag-plugins repository.